**Q: I'm not a programmer, but I have ideas for apps. I heard the head of Cognition thinks people like me will be able to build software by describing it. What exactly did he predict?**

Scott Wu, CEO of Cognition (the company that makes the AI software engineer Devin), offered this forecast in a Q&A with Anthropic. He said software development is pretty quickly getting to a world where people work with the specs, meaning specifications, and diagrams of what they want their product to be. In that world, he said, "English can be the source of truth of how we build software." Wu called this exciting because it means "way more people will get the chance to build software of their own." It is his prediction about where the field is heading.